The git proxy in Claude Managed Agents (beta) handles Git traffic for GitHub repositories attached to a session. It carries `git pull`, `git push` and GitHub REST calls on those repositories, and it injects the `authorization_token` of the `github_repository` resource into each one. Injection takes place after the request has left the sandbox, in the same way that an Anthropic-side proxy adds vaulted credentials to MCP tool calls.